**Q: A teammate says `/release-notes` was removed from Claude Code and typing it does nothing now. Is that so?**

Your teammate is mistaken. Claude Code 2.1.345 changed `/release-notes` to `/changelog`, but the old name still works. The `/changelog` command shows what's new since your last update, and you can search it.

Two other commands changed in the same release. Running `claude login` or `claude logout` used to start a session. Now they point you to these commands instead:

```bash
claude auth login
claude auth logout
```